A Claude API request can miss the prompt cache without any error even though an earlier request cached its prefix. One cause is distance. The search for a prior cache entry starts at each `cache_control` breakpoint and goes back no more than 20 positions, so an older entry beyond that range stays out of reach. This search limit in Claude prompt caching is called the 20-block lookback window.